Amara administers Claude workspaces for a university's software group. One workspace is a student sandbox whose noisy experiments would clutter the dashboards, so she wants spans from everything else and has been thinking about filtering them out at the collector.

She can make the choice at registration. When creating a telemetry destination with the Claude API's beta `POST /v1/organizations/telemetry_destinations`, the required `workspaces` parameter says which workspaces send spans to that OpenTelemetry endpoint. It has three forms: every workspace of the organization, only the workspaces on a list, or every workspace except those on a list. The third form fits the sandbox case.

The first form looks like this and doesn't take `workspace_ids`:

```json
{"workspaces": {"type": "all"}}
```

If Amara later switches to `all` with an update, that update empties the destination's workspace list.